An existing Claude Team organization that still had separate chat and Cowork after December 1, 2026 may have had an owner's earlier choice of off or "Keep disabled", may use zero data retention, or may have had Cloud code execution and file creation off. In that last case, turning the setting on before the deprecation date activates the unified Claude experience at once, provided no owner has switched it off. Other eligible organizations received it by default that day, an earlier "on" remained on, and new Team organizations start with it. The toggle is Chat and Cowork unified.